Working out why calls, direction requests or views have fallen is the kind of multi-step task that can involve a single local business or all the locations of a brand or agency client. The Windsor.ai for Local Business plugin for Claude includes an agent intended for such work, and its name is `local-business-analyst`.